pdf-lib is a JavaScript library, released under the MIT License, that creates and modifies PDF documents. According to the PDF skill reference in Anthropic's anthropics/skills repository, it works in any JavaScript environment. Code imports the names it needs from the `pdf-lib` package. One example brings in `PDFDocument` for the document itself, `rgb` for colors and `StandardFonts` for fonts such as Helvetica:

```javascript
import { PDFDocument, rgb, StandardFonts } from 'pdf-lib';
```